**Why a fast request to Claude Opus 4.8 still carried a beta header**

A developer cleaning up headers after October 15, 2026 could drop the fast mode header from Claude Opus 5.5 calls, or leave it in place without breaking anything, and needed no access request for that model. The cleanup could not extend to Claude Opus 4.8 or Claude Opus 5. On those two models the feature was still a research preview, and each fast mode request was expected to include the beta header `fast-mode-2026-02-01`.